A support-platform developer is ranking model configurations by speed. He grabbed the most obvious timing number in each tau2-bench result, the top-level `duration`, and wants to be sure it reflects how fast the agent itself responds.

It does not, according to the tau2-bench reference in the eval-audit-and-sweep skill from Anthropic's "Picking the Right Model" workshop. The top-level `duration` field includes retry backoff and the turns of the user simulator, the model that plays the customer, so it should not serve as the latency metric. The sweep's latency metric is agent generation time per task. To compute it, he takes one simulation from `results.json`, keeps the messages where `role == "assistant"`, and adds up their `messages[*].generation_time_seconds` values. That sum is the figure to compare across configurations.